**We use Claude Platform on AWS. I figured I'd list batches by sending a bearer API key to api.anthropic.com like everyone else. Is that how it works there?**

The request on Claude Platform on AWS looks different. It goes to a regional AWS host, is signed with AWS SigV4, and names the workspace in a header:

```bash
curl https://aws-external-anthropic.$AWS_REGION.api.aws/v1/messages/batches \
    -H 'anthropic-version: 2026-10-21' \
    --aws-sigv4 "aws:amz:$AWS_REGION:aws-external-anthropic" \
    --user "$AWS_ACCESS_KEY_ID:$AWS_SECRET_ACCESS_KEY" \
    -H "x-amz-security-token: $AWS_SESSION_TOKEN" \
    -H "anthropic-workspace-id: $ANTHROPIC_AWS_WORKSPACE_ID"
```

This is the List Message Batches call from the beta API reference, with the same `/v1/messages/batches` path. The `--aws-sigv4` option signs the request, `--user` supplies the access key ID and secret key, `x-amz-security-token` carries the session token, and `anthropic-workspace-id` identifies the workspace. The region appears twice, in the host and in the signing string.